**We have a key with `read:org_audit` sitting around. Can I reuse it to validate 30 marketplace branches in one batch?**

Not with that scope alone, and not all at once. The Plugins API's `validate_repository` and `validate_archive` endpoints, available to Claude Enterprise organizations, need an Enterprise Admin API key with `read:plugins` or `write:plugins`. A key holding only `read:org_audit` or `read:compliance_org_data` can't call them.

Two rate limits apply. Each validation counts as a read, and on top of that the two endpoints share a cap of 10 validations a minute for each organization. Alternating between them gains nothing, so spread your 30 validations over at least three minutes. Validations also record nothing on the Activity Feed, so save the reports yourself if you want a history of the runs.